**What an eval score actually measures**

A score from an eval of a Claude API application is meant to describe the system under test, whether a model, a prompt or a configuration. The harness, which is the code around the model call, can make the score describe something else. Its central failure mode is *conflation*: an infra error, a truncated response, a broken tool or a retry delay is stored in the same column as genuine model results, and the model is credited or blamed for the plumbing. Two parts of the setup deserve the same suspicion.

**The environment.** Consider a coding case whose test suite imports a package that the sandbox lacks. Every variant fails, and the zero reports on the sandbox. An environment needs to be complete and functional, holding the dependencies, fixtures and reachable services that the task requires. One distinction matters here. If the task deliberately withholds the package to see how the agent copes, the gap is an intended obstacle and not a defect.

**Chance.** Two runs of the same configuration can differ for reasons unrelated to the system under test. The sources to look for are unseeded randomness, stochastic simulators with no fixed seed, unordered iteration whose order reaches the model or the grader, and paths that depend on a timestamp. Pin the seeds and sort anything whose order matters. For sampling, use the parameters intended for production.

When one case fails across all variants, inspect the environment first. When scores shift between identical runs, inspect seeds, ordering and paths.